"If I let an assistant build this tonight, will it be running before my manager has seen it?" asks a marketing coordinator at a recruiting firm. She is preparing campaigns on Google Ads and LinkedIn Ads, and her manager wants to look at them in the morning.

With Opus Growth, an ad management plugin listed in the Claude marketplace, newly created campaigns on several platforms begin inactive. New Google Ads, Meta Ads, Microsoft Advertising and ChatGPT Ads campaigns start paused. New LinkedIn Ads campaigns start as drafts. In her case, the Google Ads campaign would be paused and the LinkedIn Ads campaign would be a draft when the manager arrives. The listing adds that every change Opus Growth makes is first shown as a preview and applied only after the user confirms.